Wei, a solo administrator at a nonprofit, needs to make one automation account an admin of a workspace today and has no wish to write a program for it. A single terminal command is enough.

The Claude API's Update Service Account Workspace Member endpoint, in the beta organization API, changes a service account's role in a workspace. With curl, the call is:

```bash
curl https://api.anthropic.com/v1/organizations/workspaces/$WORKSPACE_ID/service_accounts/$SERVICE_ACCOUNT_ID \
    -H 'Content-Type: application/json' \
    -H 'anthropic-version: 2026-10-21' \
    -H "Authorization: Bearer $ANTHROPIC_API_KEY" \
    -d '{
          "workspace_role": "workspace_admin"
        }'
```

Despite the variable name `ANTHROPIC_API_KEY`, the bearer value must be an OAuth access token with the `org:admin` scope, from `ant auth login --scope org:admin` or a workload identity federation rule. An Admin API key is not accepted. Wei sets the two ID variables, and `workspace_admin` replaces the account's current role, provided its membership is explicit and neither the account nor the workspace is archived.